Writing a nightly job that copies her company's Anthropic member roster into a data warehouse, a data engineer needs to know where the people sit in each reply and how the job can tell whether it has finished.

The Claude Compliance API's List organization users endpoint, `GET /v1/compliance/organizations/{org_uuid}/users`, answers with three top-level fields. `data` is an array of member objects. `has_more` is a boolean that says whether more records exist beyond the current result set. `next_page` is either a string token for the next page or null.

```json
{
  "data": [
    {
      "id": "user_01WxYzAbCdEfGhJkMnPqRsTu",
      "created_at": "2025-03-12T18:22:41.123456Z",
      "email": "jane.doe@example.com",
      "full_name": "Jane Doe",
      "organization_role": "admin"
    }
  ],
  "has_more": true,
  "next_page": "cGFnZV90b2tlbl9leGFtcGxlXzE3MzQ1Njc4OTA="
}
```

Her job stores the rows from `data` and, while `has_more` is true, repeats the request with the `next_page` token as the `page` query parameter. Its parser has to accept null for `next_page`.